Background MCP tasks, long-running tasks that an MCP tool call starts in the background, follow three steps. Claude hands the long-running job to an MCP server, it keeps working in the meantime, and it gets the result back. All of this requires a connector that supports tasks.